**Q: Before I run Anthropic's Terraform in our Google Cloud project for Enterprise Frontier Safeguards, what will it create?**

The file, `customer-bucket-setup-gcs.tf`, sets up customer-owned storage for Enterprise Frontier Safeguards (EFS, in beta). Applying it creates four kinds of things:

- the Cloud Storage bucket itself
- a Cloud KMS key with `HSM` protection that encrypts the bucket
- custom roles
- grants to Anthropic's service accounts

It also readies the bucket to hold Transcripts and Safety Cases. Because the file creates the bucket, you give a new bucket name during setup. Your organization's policies have to permit these resources; for instance, `constraints/cloudkms.allowedProtectionLevels` must allow `HSM`. You download the file from the **Connect storage** dialog in the Claude Console.